# Walkthrough: letting Claude migrate a project to Claude Haiku 5.5, then verifying it

The `/claude-api` command lets Claude help move Messages API code to Claude Haiku 5.5. Projects built on Claude Managed Agents follow separate steps for moving an agent to a new model.

**Step 1: preview.** Ask for a report of what would break. The instruction tells Claude to leave the code as it is.

```text
/claude-api list what breaks moving to claude-haiku-5-5. Don’t edit code.
```

**Step 2: migrate.** After reading the report, have Claude convert the existing project.

```text
/claude-api migrate this project to claude-haiku-5-5
```

**Step 3: search for leftover IDs.** Claude Haiku 4.5 has different names on different platforms, so look for the form yours uses:

- Claude API: `claude-haiku-4-5-20251001` or `claude-haiku-4-5`
- Microsoft Foundry and Claude Platform on AWS: `claude-haiku-4-5`
- Claude Models on Google Cloud, Anthropic managed: `claude-haiku-4-5-20251001`
- Claude Models on Google Cloud, Google managed: `claude-haiku-4-5@20251001`

**Step 4: confirm the replacement.** On all five of those platforms the new value is exactly `claude-haiku-5-5`. There is no dated variant to pin and no separate alias to choose between, because the ID is already fixed. Amazon Bedrock is not on the list, as it uses prefixed IDs.

**Step 5: handle what code edits cannot.** Find out whether your organization has a Priority Tier commitment on Claude Haiku 4.5. Claude Haiku 5.5 does not support Priority Tier, so the commitment cannot cover the migrated traffic, and capacity for it must be planned on its own.